After moving an animation studio's render-log agent onto the studio's own machines, an engineer notices that shell commands now execute locally, yet no web lookups appear in those machines' activity. She suspects that half the migration failed.

Nothing failed. In Claude Managed Agents, where the prebuilt tools of `agent_toolset_20260401` execute depends on the environment type and on the tool. With a `cloud` environment, Anthropic runs the tools on the session's container. With a `self_hosted` environment, the developer's own worker supplies and runs the file and bash tools, which explains the local shell activity. The two web tools are the exception: `web_search` and `web_fetch` always run on Anthropic's servers, in both environment types. The studio's worker therefore has to provide the file and bash tools, while web searches and URL fetches never execute on it.